An application that streams Claude API responses and logs how many tokens went to thinking has to wait until the stream is nearly over. The count isn't sent with the events that come first. It shows up once, in the last `message_delta` event, within the `output_tokens_details` object, for example `"output_tokens_details": {"thinking_tokens": 163}`. Code that records thinking usage during streaming should read it from that final event.